Reading a conversation transcript with your own code and ruling on the request is possible for Claude Enterprise organizations, and for no others. The direction of the call is from Anthropic to you: a signed `POST` lands on an HTTPS service you run, once per governed request, and your service answers allow or deny. Turning on file checks adds file frames delivered the same way. The feature is called Inference hooks, and the service you host for it is known as an AI security server.